**Project and workspace as path segments when listing memory versions**

A request for a memory store's recorded changes through Google Cloud identifies its project and workspace inside the URL: the project follows `/projects/`, and the workspace ID follows `/workspaces/`, with `/locations/global` between them. The example call sends no `anthropic-workspace-id` header. After `/invoke` comes the memory store path. An address built this way reaches the beta List Memory Versions endpoint on Google Cloud (Anthropic managed).

```
https://claude.googleapis.com/v1/projects/$ANTHROPIC_GOOGLE_CLOUD_PROJECT/locations/global/workspaces/$ANTHROPIC_GOOGLE_CLOUD_WORKSPACE_ID/invoke/v1/memory_stores/$MEMORY_STORE_ID/memory_versions
```